Mei's startup launches a fresh Agent SDK agent for each customer request. She wants every agent to have a kernel of its own, but she fears that full virtual machines would start slowly and consume memory.

Firecracker fits this need, because it is designed for lightweight microVM isolation. It can boot a VM in under 125ms with less than 5 MiB of memory overhead. It also strips away unnecessary device emulation to reduce attack surface, which matters because VM security depends heavily on the hypervisor and device emulation code.

Mei would run the Agent SDK application, or Claude Code, inside the microVM. As with any VM, the isolation is rated excellent only with correct setup, and VMs as a class carry medium to high operational complexity.